Ramp and Expensify feed card and expense detail into `month-end-prep`, the month-end reconciliation skill in Anthropic's small-business plugin. The skill says that this detail "closes the gap between what was spent and what was coded," where coding refers to how spending was recorded in the ledger. Both tools are mapped in `reference/v2_sources.md`, and using them leaves the close sequence and the close packet unchanged.